**Choosing a graph with Pagespool's Graph Maker plugin**

Pagespool's Graph Maker plugin for Claude includes two components: graph-maker and Pagespool for Chart.js, the latter connecting to api.pagespool.com. According to its description, graph-maker is meant for the moment when a person has numbers and wants to see them as a graph or chart. The plugin offers three kinds of graph, and the question being asked of the numbers points to one of them.

**Is the question how something changes over time?** Lines over time fit. The graph-maker description lists the growth of a puppy, prices, visitors, sales, savings, running times and temperatures as examples for a line graph. This kind of graph can also show a goal, a normal range and notes, so a runner tracking times could include a target time as the goal.

**Is the question how amounts compare?** Bars fit, since comparing amounts is the job that the listing gives them.

**Is the question what makes up a total?** Stacked bars fit, because they show what a total is made of.

**What if a reading was never taken?** Suppose an owner weighs a puppy every week but skips one. Pagespool states that Graph Maker leaves a missing reading as a gap and changes no number. On that claim, the skipped week would stay empty in the graph, and the recorded weights would appear unaltered.